**Mods in Claude Code**

Anthropic's changelog announced that mods are available in Claude Code, under the headline "You can now customize what Claude Code does with mods." A mod gives a user a way to change how Claude Code behaves.

In technical terms, a mod is a small function written in TypeScript. It hooks into something that Claude Code does, and Anthropic names three examples of such actions: calling a tool, asking for permission, and drawing part of the screen. Once hooked in, the function runs at one of three points relative to that action. It runs before the action, after the action, or instead of it.

Anthropic lists several things that a mod can do:

- rewrite a prompt
- block a tool call, or retry one
- redact secrets from tool output
- add buttons and panes to the terminal or the desktop app

The announcement's illustration shows one concrete case. A mod holds `git push`, and a "Push guard" question that the mod raises appears in the terminal.

Writing the TypeScript by hand is not the only way to get a mod. A user can ask Claude Code to write one, and Claude Code can then install the mod and hot reload it in that user's session. Mods are not sandboxed, and Anthropic advises installing them only from trusted sources.